The ephemeral session pattern for hosting the Claude Agent SDK creates one container per user task and destroys it when the task completes. The user can still interact with the AI while the task is in progress. This pattern is best for one-off tasks, with example workloads including bug investigation and fix, invoice and receipt extraction, document translation, and media transformation.